When several Zoom API calls run one after another, the scopes and permissions needed can differ from step to step. Checking authorization at every step, before moving on, is the approach taken for this situation in the Authorization Patterns reference of the Zoom plugin for Claude. That plugin is partner-built and lives in the GitHub repository anthropics/knowledge-work-plugins, and its patterns are examples for an application's own backend rather than Zoom's internal mechanisms.